**A GitHub address that ends in a port number**

A logistics company's GitHub Enterprise Server address includes a port, and its administrator, Ingrid, wonders whether she can skip app registration. Claude Desktop 20.10192.0 or later, on third-party inference, lets the local GitHub connector (the server built into the app) use each person's GitHub CLI sign-in without one.

She can't skip it, because GitHub CLI can't sign in to an address with a port. Ingrid needs to register a GitHub OAuth app and put its client ID in the entry's `clientId`.

Registering is also the right step in two other cases. One is limiting the token's access: without an app, Claude gets all the access of the user's GitHub CLI sign-in, within the entry's `toolsets`, `readOnly` and `toolPolicy`. The other is approving or auditing Claude's access separately: without an app, GitHub sees Claude's requests as requests from GitHub CLI.